**Q: What's the actual deliverable when you build an eval for a Claude-powered app? I'd have said the script and the score.**

**A:** The sign-offs are the real product. There are two: the person who will use the eval looks at the inputs and agrees they are the cases that matter, then looks at the grading method and agrees it measures the right thing. Skipping them is a failure mode. You can generate forty plausible-looking inputs and a sensible-looking rubric, but if the eval's user never saw them, the result is an eval nobody trusts, however cleanly the script runs.